**A deployment script that checks the shape of an identifier**

Devraj writes release tooling for a logistics company. His script uploads revised skill files to the Claude API, and before each upload it tests the skill's identifier against a pattern he worked out himself: a fixed prefix and an exact number of characters, copied from an example such as `skill_01JAbcdefghijklmnopqrstuvw`.

That check is fragile. Create Skill Version, a beta method of the Claude API, takes a single path parameter, `skill_id`, a string that uniquely identifies the skill, and the format and length of these IDs may change over time. A hard-coded pattern could therefore reject a valid ID later.

Devraj should drop the pattern and pass the stored string unchanged into the path:

```
POST /v1/skills/{skill_id}/versions
```

In a shell script, the URL becomes `https://api.anthropic.com/v1/skills/$SKILL_ID/versions`.